A sign-making shop's developer is writing the methods that let Claude run vinyl-cutter software. She has started hand-assembling reply messages for each action and wonders what format they need.

The computer toolset, in beta in the Claude Python and TypeScript SDKs, builds the `tool_result` from each method's return value:

| Tool | Method returns | Claude reads |
| --- | --- | --- |
| `screenshot`, `zoom` | `BetaScreenshotResult` | One image block |
| `cursor_position` | `BetaComputerCursorPositionResult` | `X={x},Y={y}` |
| All others | Nothing, or one line of text | A short confirmation, then the line |

A `left_click` that returns nothing yields just `Clicked.` If she wants to report something extra, the method can return one line, which follows the confirmation in a text block of its own. A TypeScript `cursor_position` that ends with `return { x, y };` for the point 640, 360 is read as `X=640,Y=360`.